dot., a feedback plugin in the Claude marketplace, names three things its users can skip, in the listing's words: "No deploy, no signup for reviewers, no switching tabs." The builder does not have to deploy the work before asking for comments, the people reviewing it do not have to create an account, and the user does not need to move to another browser tab. These are the listing's own claims about how collecting feedback with dot. works.